Amara, a grant writer at a community theater, has a proposal that is nearly done. The narrative sits in Word and the budget sits in Excel. She needs to tighten two paragraphs and make the text agree with the spreadsheet. A colleague suggests handing the job to Claude Cowork, but she has nothing to gather or build from scratch.

Claude inside Microsoft 365 suits this job better. It is an add-in for Word, Excel, PowerPoint and Outlook, and it is the choice when the work happens in the Office files themselves: editing in place and carrying context from one app to the next. Cowork is for work that pulls from many sources and ends in a deliverable. Amara can open the proposal, ask Claude to revise the paragraphs where they stand, and let one conversation carry the budget's context from Excel into Word.